**A wrapper process launches Claude Code for me and always passes `--plugin-dir`. I can't edit that command. Can I still turn the plugin off?**

Yes, through settings. A plugin loaded with `--plugin-dir` is a session-only plugin, and Claude Code lets you turn it off by setting its id to `false` under `enabledPlugins` in any settings file. That works when a parent process supplies the flag for you. If the plugin's manifest name is `hello-plugin`, the entry is:

```json
"enabledPlugins": {"hello-plugin@inline": false}
```

The same entry is the way to stop a `--plugin-dir` plugin from shadowing, that is, loading in place of, another plugin with the same manifest name.